A board observer at a subscription software company finds that revenue and profit figures tell her little about whether customers are staying or whether hiring has outrun sales. She wants those questions in the monthly review.

The portfolio-monitoring skill in Anthropic's anthropics/financial-services repository tracks operational key performance indicators (KPIs) in addition to financial ones. It lists customer count and revenue per customer, employee headcount and revenue per employee, backlog or pipeline, and churn or retention rates.

For these measures, the skill tells Claude to ask the user or infer them from the data. The observer can give Claude the customer count, headcount and churn figures when asked, or supply a package from which they can be inferred. Churn and retention rates address her first question, and revenue per employee addresses her second.